Whenever Claude stops partway through looking up sources, a news-digest app nudges it by adding a user message that says "Continue." The developer assumed that a conversation has to end with a user turn before it can be sent again.

That extra message should go. The app uses web search, a server-side tool on the Claude API, and the stop is a response with `stop_reason: "pause_turn"`, which means the server-side sampling loop reached its iteration limit. The API detects the trailing `server_tool_use` block in the paused response and knows to resume automatically. The next request should end with the paused response itself, appended unchanged as an assistant message.

```python
messages.append({"role": "assistant", "content": response.content})
# No {"role": "user", "content": "Continue."} here
response = client.messages.create(
    model="claude-opus-5-6", max_tokens=16000, messages=messages, tools=tools
)
```